**Q: Symlinked working directory plus `AGENTS.md` in Claude Code. Any catch?**

There is one. The agents-md mod, the built-in Claude Code plugin that reads `AGENTS.md` as project instructions, compares paths by their spelling. The engine, when it handles `CLAUDE.md`, resolves a symlinked alias of the working directory before deciding whether a file is inside it. The mod's README lists this among the differences a plugin cannot close through the events it has today. It matters only in the two `instructionFiles` modes that load `AGENTS.md`: `claude-md-or-agents-md`, which is the default, and `claude-md-and-agents-md`.